**Delegate Methods reference (`references/delegate-methods.md`)**

The Delegate Methods reference is a file in the `video-sdk/windows` skill of the partner-built Zoom plugin, found in the GitHub repository anthropics/knowledge-work-plugins. It covers all 80+ callback methods of the Zoom Video SDK for Windows. The skill directs developers to it when a build produces abstract class errors, which the skill says come from missing virtual method implementations. These errors appear third on the skill's list of most critical issues.